# Troubleshooting submissions to Anthropic's directory

These entries cover obstacles to getting a plugin or connector listed in Anthropic's directory through the developer portal at claude.ai/directory/manage.

## You can't submit from your account

Check the plan first. Free claude.ai accounts can't submit, while Pro, Max, Ultra, Team, and Enterprise accounts can.

If the plan qualifies, check your role. Pro, Max, and Ultra have no role requirement because you submit from your own account. Team and Enterprise let an Owner submit. An Enterprise Owner can also extend the **Directory** permission to other members by using a custom role under **Organization settings > Roles**. Members without one of these roles should ask an Owner.

## The portal refuses your plugin bundle's folder

Another organization may have submitted the same repository folder earlier. The first organization to submit a folder holds its listing, and a second organization's submission of that folder is refused. Because a listing belongs to the submitting organization, decide which one should be the long-term owner before anyone submits.

## The bundle's repository is still private

A plugin bundle is a single listing for a plugin folder, covering whatever mix of skills, commands, agents, hooks, and MCP server references the folder contains. It comes from a GitHub repository, which must be public before the listing goes live. Make the repository public.

## You have an MCPB package to submit

Local MCP servers packaged as desktop extensions (MCPB) are no longer accepted, and desktop extension listings in the directory are deprecated. Include the local server in a plugin bundle and submit the bundle.